**Our macOS privacy profile already grants access to the Claude Science desktop app. That should still cover it after it switches from a browser tab to its own window, shouldn't it?**

Not by itself. In its own window, Claude Science carries the bundle identifier `com.anthropic.claudescience`, and macOS regards it as a separate app from the browser-tab form. Any Privacy Preferences Policy Control (PPPC) profile that gives Claude Science access needs an added entry for `com.anthropic.claudescience`. This holds for the standalone desktop app on Macs, which has closed: access ended on December 16, 2026, or January 8, 2027 for Enterprise, and Claude Science is now in Claude.